**Retrospective: a domain verification that locked out a design agency**

*What the team wanted.* A company reading the Compliance API Activity Feed noticed that some members never produced `magic_link_login_succeeded`, `social_login_succeeded`, `user_logged_out`, or `account_deleted` entries. These types belong to a member's account, and the feed records them only for members on an email domain that the parent organization has verified. SSO sign-ins (`sso_login_*`) are not on that account-level list.

*What the team did.* The affected members fell into three groups: staff at `studio.example`, staff at `eu.studio.example`, and freelancers on `gmail.com`. An administrator verified `studio.example` through the **Verify your domain(s)** step of the Set up single sign-on (SSO) guide.

*What happened.*

- The parent organization required SSO, so the new domain inherited that requirement for the same products. It applied to everyone with a `studio.example` address, member or not. Several people who had not been set up in the identity provider could not sign in.
- Entries for `studio.example` members started at the moment of verification. The preceding weeks stayed empty, because the feed does not backfill.
- Members at `eu.studio.example` still produced no account-level entries. A subdomain counts as a separate domain and needs its own verification.
- The freelancers remained unrecorded. The company cannot verify `gmail.com`, and the feed does not record account-level activities for members on such a domain.

*What changed.* Before verifying `eu.studio.example`, the team added everyone with an address on that subdomain to the identity provider.